A developer at a ski resort notices something odd on her iPhone. Claude retrieves lift status from her server without trouble, yet the trail map widget beneath the result can't load its JavaScript bundle from the company's CDN.

Two different paths explain it. The widget is an MCP App, an interface that Claude renders for a tool call. Requests that it makes directly from the user's device, such as loading bundles and images or calling her own API from client-side code, go through WebKit on iOS, which omits the `Referer` header on cross-origin subresource requests. MCP tool calls take another route: they are proxied through Claude's backend and egress from Anthropic's published IP ranges, not from the user's device. The missing `Referer` affects only the first kind, so she should look for a `Referer` requirement on the CDN that serves the bundle.